Changing an exit ticket, a problem or a vocabulary item across a lesson package is meant to take a single edit, after which each document using that content matches exactly. The same holds for a source, the look-fors and the numbers in the lesson's context. Step 5d of Anthropic's `k12-lesson-plan-creation` skill achieves this by sending revisions, as targeted edits, to the baseline file before anything else. That file is `lesson.json`, and such content is registered under `shared`.